For a developer who wants to learn how tools, resources and prompts are defined with MCP, and how a client is implemented, Claude Academy has a set of lessons on exactly that. The set also covers MCP clients in general, the server inspector, access to resources and the use of prompts in the client. It appears in the course "Building with the Claude API" as the module named after the standard's full name, "Model Context Protocol".